Whether a fix is worth a round can be checked before the eval of a Claude-powered app is rerun. Ask how many cases display the failure behavior and how much of the target metric they give up because of it. If recovering all of that would still land inside the eval's noise floor, the change could not be told apart from chance. That total loss is the maximum possible gain of the fix in hill-climbing.